**Q: I assumed that removing a workspace's clearance grant request would log as an "opt_out" on the set event. Is that how the Compliance API records it?**

Removal has its own activity type. In the Claude Compliance API activity feed (`GET /v1/compliance/activities`), `platform_clearance_workspace_grant_request_cleared` records that a workspace's clearance grant request was removed. The activity carries `grant_type`, which is the clearance grant type, and `workspace_id`, which is the tagged ID of the workspace. It has no `opt_decision` field.

The related type `platform_clearance_workspace_grant_request_set` covers requests that were created or updated, and that is where `opt_decision` appears. A report that follows a grant request from creation to removal should therefore include both types in its `activity_types[]` filter.